# Troubleshooting: an exposed or misused Claude API key

## Symptom: an email from Anthropic says that a key was deactivated

**Cause.** The key was found in a public GitHub repository. Under GitHub's Secret scanning partner program, GitHub looks through public repositories for Claude API keys and tells Anthropic immediately about any that it detects. Anthropic deactivates the exposed key automatically so that it cannot be abused, and sends the affected user a detailed email about the incident.

**How it usually happens.** Committing a plaintext key to a public repository by accident is among the most common ways that Claude API keys leak, alongside entering a key into a third-party tool.

## Symptom: usage that nobody on the team recognizes

**Why it matters.** A Claude API key opens the Claude Console account in much the way that a credit card number opens a card. Someone else who obtains and uses it creates charges on the owner's behalf.

**Where to look.** Open the Logs page at platform.claude.com/logs and the Usage page at platform.claude.com/usage in the Claude Console. Anthropic recommends reviewing both pages regularly for all API keys.

**Fix.** A key that might be compromised should be revoked immediately:

1. Log in to the Claude Console account.
2. Go to the API keys page at platform.claude.com/settings/keys.
3. Find the key in question and click the menu beside it, shown as three horizontal dots.
4. Select "Delete API key."